For a freight-quote chatbot that reaches the Claude API through Okta, a developer typed only the first few characters of the app's ID, followed by an asterisk, into the access rule. A reviewer asks her to restrict it to exactly one app.

The rule in question is a Workload Identity Federation rule, which determines which Okta JWTs Anthropic exchanges for an access token. For a service app using the `client_credentials` grant, Okta sets the token's `sub` claim to the app's Client ID, and the rule matches that claim with `subject_prefix`. Pinning the app means giving the full Client ID with no trailing `*`:

```json
{
  "match": {
    "subject_prefix": "0oa1b2c3d4e5f6g7h8i9",
    "audience": "https://api.anthropic.com"
  }
}
```

She replaces the sample value with the Client ID that Okta generated when the chatbot's API Services app integration was created.